Serena, a semantic code analysis plugin in the Claude plugin marketplace, gives Claude tools that work on code symbols such as classes, functions and methods. Its listing names three of them in two groups:

```
find_symbol
find_referencing_symbols
insert_after_symbol
```

The first two, `find_symbol` and `find_referencing_symbols`, are listed as tools for symbol-level code extraction. The third, `insert_after_symbol`, is given as an example of Serena's precision editing operations.